Every command of the Anthropic CLI, `ant`, which exposes Claude API resources as shell subcommands, has the same shape: a resource, an optional subresource joined by a colon, an action, and then flags.

```
ant <resource>[:<subresource>] <action> [flags]
```

In `ant models list`, the resource is `models` and the action is `list`. A longer command shows the colon-joined form, where `events` is a subresource of the beta `sessions` resource and `--session-id` is a flag:

```sh
ant beta:sessions:events list --session-id session_01...
```